The dsar-response skill in Anthropic's privacy-legal plugin assumes the jurisdictional scope specified in the user's configuration. Its stated reason is that privacy rules, response deadlines and lawful bases vary materially by jurisdiction, with GDPR, state consumer privacy laws and sectoral regimes differing from one another. The skill warns that its analysis may not apply as written if the data subject, the processing activity or the controller is in a different jurisdiction than the one configured.